**Which model does `message_start` name in a fallback stream?**

*Server-side fallback beta, Claude API, streaming. Sometimes `message_start` has the model I requested, sometimes the backup. What decides it?*

The timing of the refusal decides it.

For a refusal before any output, `message_start` names the fallback model. The first event is held until the fallback attempt starts. You then receive the `fallback` block, which marks the switch of model, and after it the answer.

For a refusal partway through, `message_start` names the requested model, since that attempt opened the stream. The block that was open closes, the `fallback` block arrives, and the fallback model carries on.

Seeing your requested model in `message_start` therefore doesn't settle who finished the message. A handover can still come later in the stream.